An error page after accepting an admin consent link for Claude's Microsoft 365 connector doesn't necessarily mean the approval failed. The browser's address bar is what counts. When the address of the page Microsoft sends the Global Administrator to has no `error` parameter and includes `admin_consent=True`, that app is approved. The connector has two apps, M365 MCP Client for Claude and M365 MCP Server for Claude, and people can connect once both have been approved.